A Java developer who reaches for `client.beta().messages()` or the `BetaTool*` types to define a strict tool for the Claude API does not need them. The ordinary `client.messages()` path handles it, because the Java SDK treats the feature as non-beta. The definition is written with `Tool` and `Tool.InputSchema`, the two types behind strict tool use.